An open-source contributor fixes a bug in a library and tells Claude Code, "send this upstream." Claude tries to fork the project and open a pull request there, and both steps are stopped.

The cause is auto mode, Claude Code's permission mode in which a classifier model reviews actions instead of you. By default it blocks opening a pull request against a different repository or organization, forking with `gh repo fork`, and pushing to a third-party repository, unless you named that external target. Changing where pushes go with `git remote set-url` or `git remote add` is also blocked unless you named the new remote.

The fix is to be specific: he should state the exact repository to fork and open the pull request against, or the remote to add. The classifier trusts only the remotes configured when the session started, so one added or repointed mid-session isn't trusted.